A receiving supervisor cannot tell which batch of bar stock the bad parts came from, because the tags were lost. He worries that the search for another vendor will stall, or that it will guess at one batch and miss the rest.

Under the claude-for-manufacturing plugin's supplier-caused flag contract, neither happens. `lot_number` identifies the implicated material lot and may be null. When it is absent, the `supplier-quote-request` skill degrades, which means it carries on with a stated limitation instead of blocking. The contract's instruction is: "Widen the scope and say why it had to widen, never narrow it". The supervisor can therefore expect a broader scope than a single lot, along with an explanation that the lot was missing. When the lot is known, the flag from `root-cause-capa` carries it like this:

```yaml
lot_number: LOT-77219
lot_number_verbatim: "77219"
```